# Design note: JSON data in an accumulated PHP message

An application built on the Claude PHP SDK may stream a Claude API response and still want structured data at the end. `MessageAccumulator` (namespace `Anthropic\Lib\Streaming`) rebuilds the complete message from stream events, and it treats two kinds of JSON differently.

**Tool input is parsed for you.** `createStream` takes tool definitions through its `tools:` named parameter (named parameters require SDK v0.5.0 or later), and the accumulated message carries the tool input in parsed form. One case needs handling: input that was not valid JSON shows up empty. The code that dispatches tools should validate the input first and run the tool only afterwards.

**Structured output is not parsed for you.** Calling `parsedOutput()` on an accumulated message gives `null`. To obtain a `StructuredOutputModel`, the PHP class that represents the structured result, decode the text block and pass the array to `fromArray`.

The sequence below assumes that `$accumulator` has received every event through `accumulate()`:

```php
if (!$accumulator->isComplete()) {
    throw new RuntimeException('The stream ended early');
}
$message = $accumulator->message();

// $block is the text block of $message
$person = Person::fromArray(json_decode($block->text, true));
```

`Person` stands for the application's own `StructuredOutputModel`. The completeness check comes first, so a stream that stopped early raises an exception before any message is retrieved or any JSON is decoded.

The resulting division of work is simple to state. The accumulator supplies parsed tool input, the stop reason and usage. The application validates tool input and converts the text block into its model object.